Fatima, an accountant automating month-end reports, tidied her Claude Code plugin by moving every folder next to the manifest. Now none of her commands are picked up on their own.

Auto-discovery is Claude Code's automatic finding and loading of plugin components, and the plugin-structure skill in Anthropic's plugin-dev plugin (claude-plugins-official repository) lists what to check when it stops working. Component directories must be at the plugin root and not in `.claude-plugin/`, which is where Fatima went wrong; `commands/` has to move back up a level. File names should follow the conventions of kebab-case (lowercase with hyphens) and correct extensions, such as `run-tests.md` for a command. Any custom paths in the manifest, `plugin.json`, need to be verified as correct. The last step is to restart Claude Code so it reloads the plugin configuration.